Marcus builds internal tools for a logistics company. His job that follows edits in Google Drive already runs, and now he wants to know which options he has for adjusting the request, especially for the dispatch team's shared drive.

His call is `GET /changes` in the Google Drive API v3, which fetches modifications made since a cursor passed in the required `pageToken`. The endpoint reference in the google-drive plugin of anthropics/claude-tag-plugins lists eight further parameters: `pageSize`, `includeRemoved`, `restrictToMyDrive`, `spaces`, `driveId`, `includeItemsFromAllDrives`, `supportsAllDrives` and `fields`. The same reference says every request should pass `fields=` to select exactly the response fields needed, because the default set is minimal, and that `fields=*` belongs only in exploration, never in production loops. While exploring, Marcus tries:

```bash
curl -sS "https://www.googleapis.com/drive/v3/changes?pageToken=TOKEN&driveId=DRIVE_ID&includeItemsFromAllDrives=true&supportsAllDrives=true&fields=*" \
  -H "Authorization: Bearer ${GOOGLE_ACCESS_TOKEN}"
```